**`disableDirectMcpSkills`: unset versus `true` at the default change**

`disableDirectMcpSkills` is the Claude Code managed setting for skills from Model Context Protocol (MCP) servers other than connectors, plugin servers included. If a Team or Enterprise organization leaves it unset when the default changes on January 21, 2027 for members who sign in with `/login`, those skills turn on in terminal, VS Code, and local Desktop app sessions running Claude Code v2.1.347 or later. Setting it to `true` through a managed settings file or MDM policy reaches further: those servers' skills also turn off for other sign-ins, such as API keys.